More than 25 scheduled agents, or a projected total above 1.5 million tokens, marks a Claude Code dynamic workflow run as unusually big. Claude Code then flags it in the task panel under the input box, on the run's progress line, with the label `Large workflow`. Nothing is paused or capped by this flag, so the run continues unless you open `/workflows` and stop it. The agent threshold moves if you picked your own size guideline, and the label is hidden in ultracode sessions.